**"Auto" sounds like "never asks me anything." Is that what the `auto` permission policy means in Claude Managed Agents?**

No. Under the `auto` policy a tool call can pause and wait until it is approved. You select the policy in the `default_config` object of the `agent_toolset_20260401` entry, the built-in toolset in the agent's `tools` array:

```json
"default_config": { "permission_policy": { "type": "auto" } }
```

Your code therefore needs a plan for paused calls, which are answered `allow` or `deny`. If nobody is watching the run, the answer should be `deny`. Don't write a handler that replies `allow` to every paused call. The setting is part of `POST /v1/agents`, which takes the beta header `anthropic-beta: managed-agents-2026-04-01`.